**I build my Claude request object in one function and send it in another. What type annotations should I put on the params and the result?**

Use `Anthropic.MessageCreateParams` for the request and `Anthropic.Message` for the response. The Anthropic TypeScript SDK ships TypeScript definitions for all request parameters and response fields:

```typescript
const client = new Anthropic();

const params: Anthropic.MessageCreateParams = {
  max_tokens: 1024,
  messages: [{ role: "user", content: "Summarize TCP in one line" }],
  model: "claude-opus-5-6"
};

const message: Anthropic.Message = await client.messages.create(params);
```

You also get reference help while coding. Each method, request parameter and response field is documented in a docstring, and most modern editors display that text when you hover over the name.